Edit or delete first, restart second: that is the sequence for a Slack user whose message to Claude Tag was denied by Inference hooks, the Claude Enterprise check performed by an organization's AI security server. The denied message is edited, and a denied reply is deleted. Skipping this step leaves the content in Slack, where the fresh session reads it again. The user then posts one message containing only the command, either in the thread where Claude was answering or at the top level of the channel if Claude was answering there. The command is `@Claude !restart`.